An operations analyst at a home care agency, Gareth, wants to check on a running Claude session from his phone at lunch and send a colleague a link to it afterward. The agency uses Claude Enterprise with the HIPAA configuration applied, the setting that brings Claude Code (local mode) and Cowork (local mode) under Anthropic's Business Associate Agreement.

Neither plan will work, because these features are not available while the configuration is applied:

- Claude Code Remote Control, which continues a local session from a phone or browser
- Computer access, which lets cloud sessions and cloud scheduled tasks use a linked computer's files, apps and browser
- Dispatch, the Cowork agent that runs tasks in the background
- Session sharing links

Asking an Owner won't help, since "Not available" means that no setting enables the feature. Gareth has to continue his session at his own computer.